A developer who has just joined a small events company is asked to automate meeting scheduling, and she wants to know how the help bundled with her Claude plugin is laid out before she starts reading. She has installed the partner-built Zoom plugin from the anthropics/knowledge-work-plugins repository.

Its `build-zoom-rest-api-app` skill, defined in `skills/rest-api/SKILL.md`, sorts its Zoom REST API documentation library into four categories. Core concepts, in `concepts/`, explain how the API is designed, how authentication works and how rate limits behave. Complete examples, in `examples/`, walk through whole flows such as a meeting's lifecycle. Troubleshooting, in `troubleshooting/`, covers errors and common problems. References, in `references/`, document the individual Zoom API domains.

The split lets her match the folder to the question: design questions go to concepts, working flows to examples, failures to troubleshooting and endpoint detail to references.